An entry in Anthropic's Compliance API activity feed may report that a user changed their MCP tools setting while giving no old or new value. This is expected: in results from `GET /v1/compliance/activities`, `previous_value` and `current_value` for that setting can be missing or null, and a null `organization_id` on the activity always makes them null. The setting is `mcp_tools_enabled` in `claude_user_settings_updated`, as in this fragment:

```json
{
  "type": "claude_user_settings_updated",
  "organization_id": null,
  "updates": [
    {
      "type": "mcp_tools_enabled",
      "previous_value": null,
      "current_value": null
    }
  ]
}
```